Before a partners' meeting, a growth investor asks what detail she can expect on each deal behind her one-slide briefing. The funding-digest skill in the S&P Global plugin lists what Claude extracts from every funding round and calls it critical for the slide. The list starts with the `transaction_id`, needed for the Capital IQ deal link. It includes the announcement date, when the round was publicly announced, and the close date, when it officially closed. It covers the amount raised, plus the pre-money and post-money valuations if disclosed. The remaining items are lead investors, round type (Series A, B, C, etc.), security terms, advisors, and pricing trend, recorded as up-round, down-round or flat.